**Should timed runs go as fast as the runner allows?**

No. A developer comparing two configurations of a Claude API app for speed might want to launch as many tasks in parallel as possible to finish the eval sooner. For runs that are being timed, latency optimization calls for choosing one level of parallelism and keeping it. The rule is fixed concurrency rather than maxed-out concurrency, and it holds inside an eval hill-climb loop whose goal is lower latency.